# Decision guide: deploying replacement connect tokens by install type

This guide covers a Claude Enterprise MCP tunnel after a leaked connect token, the credential that a cluster or host uses to connect to the tunnel, has been revoked and the tunnel's certificates and tokens have been checked.

**How many tokens are needed?** One for each cluster or host that used the leaked token. An Owner makes them under **Connect tokens** on the tunnel's page and delivers them through your secrets manager. Deployment belongs to the engineer who runs the tunnel stack.

**Is the install on Helm, with the token stored by you?** Switch to a new Secret through `tunnel.connectTokenSecret`, and never return to the old one.

**Is the install on Helm, with a secrets tool writing the token?** Leave the Secret in place. Have the tool write the new token, verify that the Secret holds it, and never let the leaked value be written back. Then set `tunnel.tokenVersion` to any value that differs from the current one and apply the change, which restarts the pods.

**Is the install on Docker Compose?** The token lives in a file. From the deployment directory, pipe it to `sudo install -m 0400 -o 65532 -g 65532 /dev/stdin data/connect-token`, and confirm with `sudo ls -l data/connect-token` that the listing has the current time and a nonzero size. Then recreate the client and read its log:

```bash
docker compose up -d --force-recreate --no-deps tunnel-client
docker compose logs tunnel-client
```

The log should contain `relay authenticated` and no `at capacity` line.

**Was your certificate authority (CA) revoked as well?** Calls keep failing until that CA is replaced. The new connect tokens go out first, and the CA replacement follows.